Claude Opus 5 has a dedicated Anthropic guide, "Prompting Claude Opus 5," whose baseline is prior Opus models. It addresses six areas in which prompting Claude Opus 5 is different: response length and verbosity, user-facing progress updates, written deliverable length, task scope and over-verification, subagent control, and self-correction. A developer using this model should read the guide first and apply the general prompting techniques afterward.